File QA in the `pptx` skill of Anthropic's anthropics/skills repository runs `validate.py`:

```bash
python scripts/office/validate.py output.pptx                      # built from scratch
python scripts/office/validate.py output.pptx --original src.pptx  # built from a template
```

A template-derived deck always needs `--original`. The template may contain parts the XSD (the XML schema) rejects, so a bare run can report failures Claude never caused, and a genuine regression can hide among them. The flag baselines the schema and slide checks against the template. Structural checks on relationships, content types and charts ignore it and still report inherited problems.